The CorralData connector for Claude includes four tools concerned with SQL and queries:

- `execute_sql`
- `get_query_context`
- `lint_sql`
- `validate_widget_query`

They appear in the tool list on the connector's Claude marketplace page, which says that Claude can run and validate SQL on CorralData, an AI analytics platform, through natural language via AskCorral.